**What Claude Agent SDK structured outputs are for**

Structured outputs in the Claude Agent SDK make an agent's result usable by other software. Prose works well for a person reading a terminal, but it is hard to pipe into a downstream system. With structured outputs, the agent returns JSON validated against a schema the developer defines. In Python, that output can be parsed with `json.loads()` and fed straight into a system such as Salesforce, a dashboard or an alert system.